Over a year, Fatima moved her company's research agent from a single container to a serverless URL and then onto the company cluster. Usage is climbing again, users are appearing on other continents, and her roadmap has a line that reads "next hosting migration."

That line can be replaced. The Claude Cookbook's "Hosting your agent" notebook arranges hosting for a Python Claude Agent SDK agent as a three-step ladder: Docker (tier 1), Modal (tier 2) and Kubernetes (tier 3). Kubernetes is the top of that ladder, so further growth is handled by tuning the deployment rather than migrating to another host.

Fatima has three things to tune: autoscaling for the rising load, multi-region routing for distant users, and durable session stores for conversation transcripts. For the last, a `SessionStore` adapter mirrors transcripts to shared storage such as S3, Postgres or Redis.